"We killed that credential on day one, so count us as never having had it," an engineer at a marina-booking service writes in a change request. The company's MCP tunnel in Claude Enterprise is already running, a TLS-intercepting forward proxy is about to arrive, and he hopes to skip rebuilding a container.

What counts is who created the running install's certificate authority (CA). Here the setup component did, so the install is still handled as a setup-token install even though the token was revoked. A later setup run can fail if the forward proxy's CA is missing.

His build list follows from that. If the tunnel client is exempt from inspection, he adds the forward proxy's CA to `tunnel-gateway`, the image that runs the setup component and `mcp-proxy`. If the forward proxy inspects all connections, he adds it to both `tunnel-gateway` and `tunnel-client`.